Halfway through his billing month, a data consultant on the Claude Max plan lands a large contract and needs more usage right away. He worries that switching now means paying a full month twice, and he has already claimed this month's credits for the Claude API, which he uses in his scripts.

Upgrading from Max to the Ultra plan is prorated. His account is charged only on a prorated basis for the remainder of the current billing cycle. Because he has claimed monthly API credits, he receives prorated credits immediately after upgrading, and from the next billing cycle onward he gets the higher Ultra amount each cycle. He has no need to wait for his renewal date before making the move from Max to Ultra.